`ended` is the final `processing_status` for canceled batches in Claude's Message Batches API, the same value that a batch reaches when it finishes on its own. A batch that was canceled might still hold partial results, covering the requests that were processed before the cancellation. Requests that the cancellation stopped before they could be sent to the model get the result type `canceled` and aren't billed. Partial results are possible but not guaranteed.